**MCP Server Dev plugin**

MCP Server Dev (identifier `mcp-server-dev`) is a plugin listed in the Claude plugin marketplace. It consists of skills for designing and building servers for MCP, the Model Context Protocol, that work with Claude. Its guidance spans four areas: deployment models (remote HTTP, MCPB and local), tool design patterns, auth, and interactive MCP apps. MCPB here refers to an installable bundle that packages a local server together with its runtime.